Signed in with the `ant` CLI as usual, the operations lead at a wedding-planning service can work in one workspace only. She has the admin role and needs to make changes that span the company's entire Claude Console organization.

A usual sign-in is limited to one workspace. Adding `--admin` to `ant auth login` changes the reach: the flag adds the `org:admin` scope to the scopes that a sign-in already requests, and the resulting admin sign-in can make changes across the organization.

```bash
ant auth login --profile admin --admin
```

A profile is a named sign-in that the CLI keeps, and here `--profile admin` puts this one under a separate name. The command needs the latest version of the CLI. It also makes `admin` the active profile for her other shells, so she notes the current one with `ant profile list` beforehand and switches back when the work is done.